**Q: My understanding is that Claude Security just flags possible vulnerabilities and leaves the rest to us. Does the Tenex workshop show anything beyond that?**

It shows more than flagging. The description of "Claude for Security Leaders: Cyber 101 Virtual Workshop with Tenex", a session from Anthropic and its partner Tenex, gives Claude Security three jobs: it finds a vulnerability, checks that the vulnerability is real, and tracks it until it is fixed. Attendees see this in the part of the workshop called "How Claude Security works", which also includes a demo of the Claude Security plugin.